# Troubleshooting Authorization Problems in a Zoom Integration

These questions follow the common authorization errors and sample backend code in the authorization-patterns reference of the partner-built Zoom plugin for Claude (anthropics/knowledge-work-plugins).

**The response is 401 `unauthorized`. What went wrong?**
No token was provided. Include the Authorization header in the request.

**A token was sent, but the response is 401 `invalid_token`.**
The token has expired or has been revoked. Refresh it, or re-authenticate.

**What does 403 `insufficient_scope` mean?**
Scopes are the named permissions on an OAuth token, such as `recording:read`, and this token is missing one that the operation requires. Request additional scopes.

**How is 403 `forbidden` different?**
Here the cause is that the user lacks access to the resource. Check the user's permissions.

**When does 403 `access_denied` appear?**
It marks an admin-only operation, and the listed solution is to use an admin account.

**A chain of calls finished without an error, yet one step has no data. Why?**
If the chain ran through the reference's `executeWithDegradation` function, which checks the token's scopes before each step, an optional step may have been skipped. When the token lacks scopes for an operation marked `required: false`, the function runs this branch:

```javascript
console.warn(`Skipping ${op.name}: insufficient permissions`);
results.push({
  name: op.name,
  skipped: true,
  reason: 'insufficient_permissions',
  required_scopes: op.requiredScopes
});
continue;
```

The warning in the log names the step, and the entry in the results has `skipped: true` along with the scopes that the step needed. Because of `continue`, the remaining operations are still processed and the chain does not fail on account of that step.